The Go SDK's tool runner for the Claude API (beta) wraps whatever a tool handler returns in a `tool_result` block, and the `cache_control` field of that outer block is not currently settable. The runner offers no hook for changing the wrapper. Prompt caching is still reachable, because the handler controls the inner content block and can set `cache_control` there. On an `anthropic.BetaTextBlockParam`, the corresponding Go field is `CacheControl`.